A 503 received while signing a Claude Enterprise member out through the Admin API means the request should be repeated, and the repeating ends once the status is 200. A different outcome is status 400 with `cannot_sign_out_primary_owner`, which relates to who cannot be signed out this way. Both responses can come from the beta endpoint `POST /v1/organizations/users/{user_id}/sign_out`, used to sign a member out everywhere without removing them from the organization.